**MCP servers that call other APIs or proxy OAuth**

Does your Model Context Protocol (MCP) server make calls to other APIs? Each one requires its own token, obtained separately by the server, and the security topic to read about is Token Passthrough. Does your server proxy OAuth through a single static client ID? Then user consent is required for every MCP client individually, and the topic that covers this case is the Confused Deputy Problem.